Someone handling legal matters with no regular attorney is told where to find one during Legal Builder Hub setup. The quickest route offered is a regulator's referral service: a state bar for US users, the SRA or Bar Standards Board for England & Wales, and the Law Society for Scotland, NI, Ireland, Canada or Australia. Many of these, the guidance says, offer free or low-cost initial consultations. Law school clinics and SCORE mentors are suggested for small businesses, while legal aid organizations are suggested for individuals. Claude adds this when role 3 is chosen in the `cold-start-interview` skill of `legal-builder-hub`.